A genealogy research service has moved its Claude workspaces to a new bucket and is surprised to get a failure notice about the old one, which no workspace uses anymore.

The notice is expected. Anthropic's daily check, which starts the `external_storage.failed` and `external_storage.recovered` organization webhook events (beta, Claude API), covers two kinds of customer-owned storage bucket. One is any bucket that a workspace uses for Sealed Safety Data. The other is any bucket in the `draining` status, meaning workspaces have stopped using it. The old bucket is `draining`, so the handler should expect its `estrg_` ID in `data.id`.

There is a limit in the other direction. For a bucket that receives only Transcripts and Safety Cases, the events shouldn't be relied on, and hearing nothing doesn't show that such a bucket is healthy.